**Pyright LSP: what it provides and which files it supports**

Pyright LSP, the Claude Code plugin built on Microsoft's Pyright type checker, provides three things according to its Claude marketplace listing: real-time type checking, error detection and code intelligence. The listing says these apply to Python projects of any size. Two file types are named as supported, ordinary `.py` files and `.pyi` stub files.